The `claude-api` Agent Skill relies on progressive disclosure, which means Claude loads only the relevant parts of the skill's documentation instead of all of it at once. Three things determine what is relevant: the project's programming language, the surface in use (the Messages API or Claude Managed Agents, which is in beta), and the current task, such as tool use, streaming or batches. The purpose is to keep context efficient.